# A conversation about leftovers in self-hosted Claude Managed Agents

Two engineers were looking at storage in their self-hosted Claude Managed Agents deployment, where the team runs the server, database, and sandboxes itself.

**Priya:** I deleted the test session through the API. Is everything about it gone?

**Tomás:** The session and its history are out of the database, but the server holds on to the session's ID. A delete also doesn't reach our database backups, exported logs and traces, or what the agent wrote to a memory store. Check that it went through, too. The server can refuse while a session is running.

**Priya:** It succeeded. What about the session's files under `/workspace`?

**Tomás:** We're on Docker Compose, so they sit in a volume on the Docker host until the stack removes that volume. A stopped stack removes none. On Kubernetes, the volume can outlast the delete as well.

**Priya:** That session cloned a private repository.

**Tomás:** Then everyone in the host's `docker` group can read the clone, like any other `/workspace` file.

**Priya:** We have the Files API on. Are file contents in the database?

**Tomás:** Only each file's name, size, and owner are there. The contents are in our file store, which can be a bucket or a directory.

**Priya:** And the vault credentials, the ones that the server stores? We configured a secret manager last month.

**Tomás:** Each credential created since then has its secret in the secret manager rather than the database. Secrets that the server stored before that haven't moved, so the database still has them.